**How a fresh session learns where the project stands**

An agent session that opens on day three of a project needs to know what the earlier sessions accomplished. Reading the files under `/memories` as its first action restores that state, sparing it another tour of the code base and a replay of past decisions. It then owes the same to its successor: completed and remaining work go into the progress log before it ends. These two habits are the subsequent-session and end-of-session steps of the multisession software development pattern for the Claude API's memory tool.